**Claude Code sessions that fetch claude.ai connectors themselves**

Terminal, VS Code, JetBrains and Agent SDK sessions of Claude Code share one way of getting claude.ai connectors, the MCP (Model Context Protocol) servers that come from claude.ai: Claude Code fetches them from claude.ai on its own. In these four session types, the connectors answer to Claude Code's own connector settings, such as `disableClaudeAiConnectors`, and to the managed MCP configuration. Cloud sessions and the Claude desktop app's local and SSH sessions receive connectors by other routes and follow other controls.